Separating skills that users created from skills that Anthropic created is a one-line filter in the Anthropic Terraform provider (public beta). The value `"anthropic"` keeps only the Anthropic-created ones, while `"custom"` keeps only the user-created ones. Either string goes into `source`, an optional argument of the `anthropic_beta_skills` data source, which lists skills.

```hcl
data "anthropic_beta_skills" "from_anthropic" {
  source = "anthropic"
}
```